A private tutor has six months of profit on her books and assumes her next estimated payment should be calculated on that half-year amount alone. She asks why the calculation starts from a twelve-month number instead.

In the tax-season-organizer skill of Anthropic's Small Business plugin, the tax math runs on annualized net profit, which is year-to-date profit projected across the full year (YTD ÷ months elapsed × 12). The reason is that self-employment (SE) tax, the income tax bracket and the Social Security wage base all apply to a full year of income. The skill gives Claude an order of steps: compute SE tax and federal income tax on the annualized net, then divide the resulting annual liability across quarters. Because the annualized figure is only an estimate, Claude also shows the actual year-to-date profit beside it, with each number labeled.